**Fitting a timetable to the space available**

Lars wrote a school timetable that renders in Claude. He hard-coded a wide layout, and the columns get squeezed when the timetable has less room than he expected.

His timetable is an MCP App view, one rendered instance of the app's UI in Claude. A view should choose its layout from `hostContext.containerDimensions`, which gives the size of the view's container in pixels. In `fullscreen` mode, used for both the side panel and full screen, it has `width` and `height`, once Claude has measured the container. In `inline` mode, in the conversation, it has `width` and `maxHeight`.

With the MCP Apps SDK in TypeScript, Lars checks that a size exists before he uses it:

```ts
const size = app.getHostContext()?.containerDimensions;
document.body.classList.toggle("compact", !!size && "width" in size && size.width < 600);
```